**Does a revoked tunnel CA keep working until the server certificates it signed run out?**

It doesn't. Revoking a certificate authority (CA) on a Claude Enterprise MCP tunnel takes effect at once: requests fail immediately on every install that still uses it. They keep failing until an Owner adds that CA again or you replace it. For that reason, revocation waits until the new certificate is being served and a test with a tool call passes. At that point, ask an Owner (Owner or Primary Owner) to open the tunnel from **Organization settings > Tunnels** in claude.ai. Under **Certificates**, they revoke the CA matching the old fingerprint you recorded at the start.